**What exactly does Claude look for when it checks a generated image under the QuickDesign skill?**

The skill gives a checklist meant to take about 5 seconds, run before an edited image is shown for approval. Hands need five fingers each, wrists clearly connected to forearms, a natural curl around held objects, and no doubling or floating. Eyes should be a matching pair with intact pupils and symmetric eyebrows. There should be only two ears, symmetric, with matching jewelry if any. The mouth needs a natural shape, undistorted lips and unbroken teeth. Held objects need a natural grip and logical contact points, without phasing through. Finally, Claude looks for extra arms, doubled features, floating limbs and surreal artifacts, which shouldn't appear unless explicitly requested.